During code review at a furniture-restoration marketplace, Giulia flagged what looked like a contradiction in the listing assistant's setup: the same word was set to true on one line and to false a little further down.

Both lines are correct in Claude Managed Agents (beta, `managed-agents-2026-04-01`), because `enabled` works at two levels of the `agent_toolset_20260401` entry, the built-in toolset in an agent's `tools`. Inside `default_config` it is the default for the whole toolset. Inside an item of `configs` it is the setting for the one tool given in `name`.

```json
{
  "type": "agent_toolset_20260401",
  "default_config": { "enabled": true, "permission_policy": { "type": "auto" } },
  "configs": [
    { "name": "bash", "enabled": false },
    { "name": "web_fetch", "enabled": false },
    { "name": "web_search", "enabled": false }
  ]
}
```

Sent to `POST /v1/agents`, this entry turns tools on in general and three named tools off. The `auto` policy can pause calls for approval: answer `deny` in unwatched runs, and never `allow` every paused call.